From up to a week down to roughly an hour: that was the reported change in the time needed to analyze community feedback once Claude was in pilot use. Producing a report fell from 8 hours to 30 minutes. Both figures come from staff on the Community Accountability Reporting Mechanism, or CARM, the community feedback channel run by the humanitarian organization Prosper Global.